**Q: I keep hitting my usage limit in Claude Code. Would claiming the $200 of API credits on my Ultra plan give me more headroom there?**

It won't. The API credits included with Claude Max, Ultra, and Team plans don't change your usage limits in Claude or in Claude Code, in either direction. Those limits stay as they are whether or not you claim. The credits also can't pay for Claude Code or for extra usage in the Claude apps. They are meant for Claude Platform, where they cover the Claude API, Claude Managed Agents, the Claude Agent SDK, and the playground in the Claude Console.